Parsing code that looks for a `thinking` block or introductory text ahead of a tool call finds neither in some Claude API responses: the `tool_use` block comes first. Asking Claude Opus 5 for a preamble doesn't change that, and according to Anthropic's testing, leaving out the explanation appears not to lower performance. With `tool_choice` set to `auto`, Claude can think or explain before calling a tool. The response shape described here results from forced tool use, `tool_choice` type `any` or `tool`, on models that accept it.